# Questions about projects after moving Claude Desktop on 3P to a new device

These answers cover both ways of moving Claude Desktop on third-party (3P) data: a copy made by an administrator, and an export file that the user imports.

**My administrator copied my data. What does each project need?**
For any project you use from Chat, click **Add** next to **Folder** and select **Choose a different folder**. If you see **Choose a folder** in the menu instead, select that first. Select the same folders as before, then begin a new conversation in the project.

**After the copy, the files I added under Files aren't listed. Why?**
In Claude Desktop 20.3155.0 or later, those files live in a folder, and the project's page now shows it in the **Folder** row in place of the list under **Files**. Include that folder when you select folders again.

**I imported an export instead. What do I do?**
Projects move, but two steps remain. Accept each project's instructions on its page, and add the project's folder again if you want to use its files in Chat.

**Does an export always bring a project's files?**
No. A project created in Claude Desktop 19.9903.0 or later has only the folders you chose for it, so its files move only when you chose a folder directly inside the **Projects** folder (by default `~/Claude/Projects`). From version 20.3155.0, files that you add to a project yourself move too, because the app stores them in such a folder. As with a copy, the new device lists that folder in the **Folder** row and doesn't list the files under **Files**.